**Q: If I accidentally drop the firewalled macOS or Windows script from `test-e2e` in claude-agent-sdk-python, the hardening check will catch it, won't it?**

It will not. For the `test-e2e` job in `test.yml`, the workflow hardening check in anthropics/claude-agent-sdk-python makes sure that the matrix's only Linux entry is `ubuntu-24.04-firewall`, the runner that filters outbound traffic. It does not look at the steps that run the tests on macOS and Windows.

Those steps use `.github/scripts/run-e2e-firewalled-macos.sh` and `.github/scripts/run-e2e-firewalled-windows.ps1`, which run the tests as a separate non-administrator user limited by the OS firewall to the Claude API. Because the check does not cover them, the repository's CLAUDE.md says to keep the two scripts by hand.